Three kinds of Android app serve as high-level scenarios for embedding Zoom meetings: a technician app used for field service, a branded consult app for healthcare, and an app for training or coaching sessions. These three scenarios come from the Android Meeting SDK skill of the Zoom plugin for Claude, which is partner-built and published under `partner-built/zoom-plugin` in the anthropics/knowledge-work-plugins repository on GitHub.